On a `cloud` environment in Claude Managed Agents (beta), `networking` chooses between `unrestricted` and `limited` egress for containers in Anthropic's infrastructure. On a `self_hosted` environment, where tools execute in a container you run, the block does not apply. Fields such as `allowed_hosts`, `allow_package_managers` and `allow_mcp_servers` live inside that block, so they are not the way to restrict a self-hosted sandbox. You control egress from the container yourself. Self-hosted environments also place no limit on the `web_search` and `web_fetch` tools, which run on Anthropic's servers.